**Haiku 5.5 or Haiku 4.5 in Claude Code**

Haiku 5.5 is what Claude Code users on the Anthropic API get from the `haiku` alias. Users on Amazon Bedrock, Microsoft Foundry, Google Cloud's Agent Platform, Claude Platform on AWS or Claude Models on Google Cloud (Anthropic managed) get Haiku 4.5 from that same alias. Claude apps gateway sessions also land on Haiku 4.5 when the gateway has it. When it doesn't, Claude Code v2.1.354 or later picks the newest Haiku version available from that gateway.